**`color-background-*`, `color-text-*`, and `color-border-*`**

The `color-background-*`, `color-text-*`, and `color-border-*` token families set the background, text, and border colors of an MCP App, an interactive interface within a Claude conversation. The host client delivers them as CSS custom properties. Each family has the same ten variants: `primary`, `secondary`, `tertiary`, `inverse`, `ghost`, `info`, `danger`, `success`, `warning`, and `disabled`. Examples include `color-background-primary` and `color-text-danger`.

```css
.card {
  background: var(--color-background-secondary);
  border-color: var(--color-border-primary);
}
```